Tool outputs in Claude for Outlook, as sent to an organization's custom OpenTelemetry collector, can hold mail and calendar content about people other than the user. They can include emails, attachments, and calendar entries that Claude reads with a tool, along with the names and email addresses of senders, recipients, and attendees. When Claude looks for a meeting time, other people's free and busy times can appear too. The collector can also receive a person's meeting titles if that person's calendar sharing lets the user see them.